Does an automated safety pipeline leave the same trace as a human reviewer when it initiates CMEK content preservation on Claude Platform? According to a clarification dated July 10, 2026, a preservation event is written in both cases. That day's Access Transparency documentation update also added a sample payload, an example of filtering, and the reason codes `csae_report` and `policy_violation_investigation`. The event that all of this material covers is `cmek_preserve`.